Making Claude Code's auto mode classifier more or less permissive for a particular kind of work was done at one company by tuning the classifier's injected prompts. The classifier is the component that judges each agent action in place of a manual approval. The teams that learned to do this, Anthropic reported in August 2026, were those handling core intellectual property at Garner Health, the healthcare technology company. Before auto mode, those same teams were the ones most doubtful about skipping permissions.